`CMA_INFERENCE__LIST_MODELS` maps to `inference.list_models`, a setting for self-hosted Claude Managed Agents servers on the `bedrock` provider and no other. At its default of `true`, the server reads the lists of Claude models that Amazon Bedrock provides. Having those lists lets agents use a model that came out later than the server's own release.